**What happens to streamed text when Claude Fable 5 is blocked midway**

Text that a client has already received from Claude Fable 5 stays in the response even if the safety classifier steps in mid-stream, provided `fallbacks` is configured on the Messages API request. Claude Opus 4.8 picks up from that partial output on the same stream, and no streamed content is thrown away. The final message therefore holds three parts in order: the partial, a `{"type": "fallback"}` content block at the boundary, and the continuation. This is the mid-stream behavior of server-side fallback, a beta feature of the Claude API and Claude Platform on AWS.